A member who wants Claude to check an analysis done in a Cowork task cannot rely on auto-review, since Claude Science (beta) doesn't run it in Cowork. The check comes from selecting **Review** in the side panel of the task, after Claude has made use of Claude Science. That selection runs the Reviewer. It needs a newly started Cowork task and Claude desktop app version 19.56994.0 or newer, which is higher than the 19.28495.1 needed for Claude Science in Cowork generally. Interactive viewers remain usable in Cowork.